**Questions and Answers: Building With Claude Code Without Writing Code**

Adam Ward, on Anthropic's marketing team, built a weekly Slack digest for sales reps with Claude Code. His August 2026 article puts his position in one line: "You don't need to code, you need to explain."

*What does a non-technical marketer say to Claude Code first?*
Ward tells Claude that although he is not technical, he has a specific challenge. He asks to be treated as a product manager who deeply understands the business problem and to be worked with step by step. Often he records his spoken explanation and provides the transcript, so that Claude has all the business context.

*Where did the time for the project come from?*
It came from a marketing hackathon devoted to rebuilding repeatable processes and workflows with Claude Code, where Ward and his team spent an hour on the digest. In his view, casual and often peer-led learning opportunities of this kind allow experimentation that people would not otherwise carve out time for.

*What does a plain-language instruction look like in practice?*
The field events sheet had its columns rearranged three times in six weeks. The prompt stopped saying "look at Column C" and now says something like "Look at the column with the event URL." It also opens each run by reading the header row and verifying the column map.

*How does business judgment get into the prompt?*
Corrections become explicit rules. After a seller objected to an engineering VP being recommended for a knowledge-worker workshop, contact titles were checked against each event's intended audience, with mismatches dropped without comment. Other rules keep retail accounts off finance dinner invitations and send brand-new sellers without accounts a short welcome note rather than a blank message.